The Blackbaud plugin for Claude provides six tools, as shown on its Claude marketplace listing:

- `get_constituent_details`
- `search_for_constituent_by_name`
- `search_for_event_by_name`
- `get_event_details`
- `get_gift_details`
- `generate_content`

Three of the names begin with `get_` and refer to constituent, event and gift details. Two begin with `search_for_` and refer to finding a constituent or an event by name. The remaining tool is `generate_content`.